Cmd+Option+1 through Cmd+Option+9 select an environment on the new session screen of the Claude Desktop Code tab, and Cmd+Option+0 opens the **New environment** dialog. An environment is where Claude runs for that session. Both shortcuts apply to the new session screen in the Code tab's current layout. The keys given here are for macOS; on Windows and Linux, Cmd+Option is replaced by Alt, giving Alt+1 to Alt+9 and Alt+0.